**Q: I'm new to OAuth and building an Express app that connects to users' Zoom accounts. What should happen when someone clicks "Connect to Zoom"?**

Your server creates a random `state` value, remembers it, and sends the user to Zoom's authorization URL. The REST API authentication guide in the Zoom plugin (`partner-built/zoom-plugin` in Anthropic's knowledge-work-plugins repository) has a complete User OAuth 2.0 example built with `express`, `axios` and `crypto`. Its `/auth/zoom` route saves `state`, a random string for CSRF protection, in the session and redirects with four query parameters:

```javascript
app.get('/auth/zoom', (req, res) => {
  const state = crypto.randomBytes(16).toString('hex');
  req.session.oauthState = state;
  
  const authUrl = new URL('https://zoom.us/oauth/authorize');
  authUrl.searchParams.set('response_type', 'code');
  authUrl.searchParams.set('client_id', ZOOM_CLIENT_ID);
  authUrl.searchParams.set('redirect_uri', REDIRECT_URI);
  authUrl.searchParams.set('state', state);
  
  res.redirect(authUrl.toString());
});
```